Five minutes is a safe interval for refreshing the cached keys that a service uses to verify `CLAUDE_CODE_SESSION_ACCESS_TOKEN`, the JWT given to Claude Code sessions in self-hosted environments. That interval matches the header returned with the keys, `Cache-Control: public, max-age=300`. No credentials are required to download them, and they arrive as a standard JSON Web Key Set from `https://api.anthropic.com/v1/code/.well-known/jwks.json`. Self-hosted environments are available in public beta to Team and Enterprise plans.